**Our prod and dev workspaces have nearly the same color and people mix them up. Do I have to recreate one?**

No need. Both the color and the name of a Claude Platform workspace can be edited in the Claude Console. On the Workspaces page (`platform.claude.com/settings/workspaces`), select the workspace from the list, open the **More actions** menu (the three dots), and choose **Edit details**. Pick a new color, adjust the name if you like, and save.

Check whether one of the two is your organization's default workspace before planning a rename. The default workspace can't be renamed, and it can't be archived or deleted either.